**Q: I'd expect the basic controls in the Binder Gauntlet back-test to separate cleanly, with PD-1 high and the negatives near zero. Did they?**

They did. Against PD-L1, the anchor controls in the back-test of Anthropic's Binder Gauntlet skill split widely on "all three", the mean ipSAE interface confidence of two ESMFold2 configurations and Protenix. Natural PD-1 ectodomain (PDB 4ZQK, chain B) scored 0.83 and engineered high-affinity PD-1 (PDB 5IUS, chain A) scored 0.84. Among the negative anchors, shuffled natural PD-1 scored 0.00 and barstar (PDB 1BRS, chain D) 0.03. These values reproduced the rubric's Part 3 table, measured the day before, to within 0.02 in every entry, which puts the two batches on one ruler. All are computed scores, not binding measurements.